**Q: Our Owner says the domains are now allowed under Allow network egress (we have the unified HIPAA configuration applied). Is there anything left for me to do? Can I just switch my Claude Code cloud environment to Full?**

One step is yours, and **Full** isn't an option because it can't be saved. Open the dialog for **Default** or your other personal environment and select **Limited** in the **Network access** selector, which stays active under this configuration. Then save the environment and start a new Claude Code cloud session.

Network secrets stored on the environment need attention as well. An Owner still has to allow the host of a network secret before sessions can reach it, so pass that host name along if it isn't allowed yet.